**Headers of the Get a Dream endpoint**

Get a Dream (`GET /v1/dreams/{dream_id}`) in the Claude API accepts three optional headers: `anthropic-version` (a string), `anthropic-beta` (an array of beta values) and `anthropic-workspace-id` (a string). The endpoint fetches a dream, an asynchronous job that reorganizes a memory store, and belongs to the research-preview Dreams API. Anthropic's example requests send these two values:

```
anthropic-version: 2026-10-21
anthropic-beta: dreaming-2026-04-21
```